A protocol contributor thinks the community moved too early when it scheduled a Model Context Protocol (MCP) feature for retirement. Circumstances have changed, and he wants to know whether the decision can be undone.

It can, under SEP-2596, the MCP feature lifecycle policy created on 2026-04-17. A Deprecated feature, meaning one still in the specification but scheduled for removal, MAY be restored to Active. He would write a new SEP (an MCP proposal) that supersedes the deprecation SEP and documents the changed circumstances. Restoration follows the same approval path as deprecation.

The earlier clock does not carry over. If the restored feature is deprecated again later, the minimum deprecation window, the time it must stay Deprecated before it is eligible for removal, is measured afresh from the revision in which the new deprecation takes effect. SEP-2596 is a historical record, so he should confirm the rules in the current MCP specification.